The Claude Science desktop app on Windows leads to a single, optional prompt for administrator approval. Granting it lets Command Prompt scripts and git run inside cells, where the app runs code, and lets PowerShell cells change folders. Python and R cells don't depend on the approval and work without it. The behavior belongs to the standalone app, which has closed: access ended on December 16, 2026 (January 8, 2027 for Enterprise), and Claude Science is now in Claude.